# How to gather Claude Academy materials for teaching AI fluency

Claude Academy's AI Fluency collection includes a group of items for people who teach or facilitate. The steps below suggest one order for working through them along with two supporting items.

**Step 1: Learn the framework.** Begin with "AI Fluency: Framework and foundations", one of the collection's starting points. It teaches the 4D framework (Delegation, Description, Discernment, and Diligence) as a way to collaborate with AI effectively, efficiently, ethically, and safely.

**Step 2: Pick a course for instructors.** Two are offered:
- "Teaching AI Fluency" has 7 lessons and 1 quiz.
- "AI Fluency for pK-12 Train the Trainer" has 4 lessons.

**Step 3: Add the short tutorials.** Three are listed for teaching and facilitating, and together they take 26 minutes:

| Tutorial | Length |
|---|---|
| Getting good at Claude: A research-backed curriculum | 6 minutes |
| Anthropic Education Report: The AI Fluency Index | 10 minutes |
| A discussion guide for the AI Fluency Index | 10 minutes |

The second and third both concern the AI Fluency Index, so they can be taken as a pair: one is the report and the other is a guide for discussing it.

**Step 4: Keep a reference for concrete behaviors.** When learners ask what fluent use of AI looks like in practice, turn to the tutorial "The 4 Ds of AI Fluency — Behavioral Indicators". It lists in full the AI fluency behaviors cited in the Anthropic Education Report. It is built as a quick reference, showing what each behavior looks like next to specific tactics to try in day-to-day work.